# How to Set Up the Claude Agent SDK Cookbook

These steps prepare a machine for the recipes in the `claude_agent_sdk` directory of Anthropic's claude-cookbooks repository. The recipes teach agent building with the Claude Agent SDK, from its fundamentals up to multi-agent orchestration and production deployment.

**Step 1: Install the tools.** If they are not already on your machine, install uv, Node and the Claude Code command-line interface (CLI).

```
curl -LsSf https://astral.sh/uv/install.sh | sh
npm install -g @anthropic-ai/claude-code
```

The `claude-agent-sdk` package bundles the CLI, so you can skip the `npm` command unless a notebook names the separate CLI install among its own prerequisites.

**Step 2: Clone the repository and build the environment.**

```
git clone https://github.com/anthropics/claude-cookbooks.git
cd claude-cookbooks/claude_agent_sdk
uv sync
```

The resulting uv environment provides a single kernel on which every notebook runs. A notebook that installs its own requirements in its first cell also runs on any other kernel.

**Step 3: Register the virtual environment as a Jupyter kernel.** This makes the environment usable from inside the notebooks.

```
uv run python -m ipykernel install --user --name="cc-sdk-tutorial" --display-name "Python (cc-sdk-tutorial)"
```

The kernel's name is `cc-sdk-tutorial`, and its display name is "Python (cc-sdk-tutorial)".

**Step 4: Add a Claude API key.** Go to platform.claude.com, sign up or log in, and click "Get API keys". Copy the key and paste it into your `.env` file after this variable name:

```
ANTHROPIC_API_KEY=
```